How can an organization trust that its history of access events is intact without relying on Anthropic's serving systems to say so? It runs the check itself. Access Transparency events, which record access to covered content by Anthropic personnel, are also kept in a signed record that is append-only, with inclusion and consistency proofs that the organization verifies on infrastructure it operates. This record is a beta feature called the transparency log.